Kenji is writing his first MCP server for a recipe catalog, targeting the 2026-07-28 revision. He asks to follow a resource, his handler replies without any error, and yet the subscription never goes live. He waits, expecting the client to try again.

The stream-status badge in the MCP Inspector's Subscriptions section names the problem. On a modern-era connection (2026-07-28), **Subscribe** sends `subscriptions/listen`, and the subscription counts as confirmed when the server sends `notifications/subscriptions/acknowledged`. If the server answers the listen with a plain result and never sends that acknowledgement, the badge shows `Not acknowledged`. The Inspector does not retry in that case, so waiting changes nothing. This differs from a dropped stream, where the badge shows `Reconnecting...` and the listen is re-sent. Kenji's fix is to make his server send the acknowledgement.